**SCIM welcome email got switched. Is `enabled` the old state or the new one?**

The new one. In the Claude Compliance API (`GET /v1/compliance/activities`), the activity type `org_sso_scim_welcome_email_toggled` records that the organization's SCIM-provisioned welcome email was toggled. Its `enabled` field is a required boolean stating whether the SCIM welcome email is enabled after the change. The earlier state is in `previous_enabled`, an optional boolean that can be null, so it may not be available on a given activity. An activity with `previous_enabled` set to `true` and `enabled` set to `false` means the welcome email was turned off.